A platform engineer at a logistics firm is reviewing a newly generated data analysis skill and needs to know whether its name and summary follow the expected form. The reference is `skill-template.md`, part of the data-context-extractor skill in the data plugin of Anthropic's anthropics/knowledge-work-plugins repository. Its frontmatter, the metadata block at the top of the file, looks like this:

```markdown
---
name: [company]-data-analyst
description: "[COMPANY] data analysis skill. Provides context for querying [WAREHOUSE_TYPE] including entity definitions, metric calculations, and common query patterns. Use when analyzing [COMPANY] data for: (1) [PRIMARY_USE_CASE_1], (2) [PRIMARY_USE_CASE_2], (3) [PRIMARY_USE_CASE_3], or any data questions requiring [COMPANY]-specific context."
---
```

The engineer can check four things against it. The name is the company followed by `-data-analyst`. The description names the warehouse type. It mentions entity definitions, metric calculations and common query patterns. It lists three primary use cases and ends with a catch-all for any data question needing company-specific context.